`strategic-brief` is a custom slash command in the chief of staff agent example, one of the Claude Agent SDK examples in Anthropic's claude-cookbooks GitHub repository. Its definition lives at `claude_agent_sdk/chief_of_staff_agent/.claude/commands/strategic-brief.md`. The command's stated purpose is to generate a comprehensive strategic brief by coordinating analysis from two perspectives, financial and talent. The file records that purpose in its `description` field:

```yaml
name: strategic-brief
description: Generate a comprehensive strategic brief by coordinating analysis from both financial and talent perspectives
```